Marcus manages a help desk whose staff take many escalated customer problems over video each day. His agents keep switching between the call and the customer's record in another window, and he asks whether a Mac app could bring the two together. The support command center scenario fits his question. It appears in the macOS Video SDK scenarios of the Zoom plugin, a Claude plugin for planning, building, and debugging Zoom integrations, kept as a partner-built plugin in the anthropics/knowledge-work-plugins repository. The scenario is an agent desktop app for high-volume escalation sessions, and it integrates with internal case/ticket panels. For Marcus, that yields two points for his developers' brief: a desktop app for agents who handle many escalations, and integration with the company's own case or ticket panels.